**Is the Claude Code program actually on this Mac or Linux machine?**

Before editing PATH to fix a missing `claude` command, confirm that a native install of Claude Code exists. Its absence shows up as `No such file or directory`, and the response depends on history: people who installed through Homebrew, npm, or a Linux package manager should look for conflicting installations, and everyone else should install Claude Code. Seeing the file listed means you can move on to examining PATH. On macOS and Linux the test is:

```bash
ls -la ~/.local/bin/claude
```